Forty components in Henrik's front-end project import a helper that has been renamed. He also has a search that returns hundreds of matches when only a dozen matter, plus lint, type-check, and test commands that don't depend on one another. He has been writing throwaway shell scripts to spare Claude Code the back-and-forth.

All three jobs fit Code Mode, an experimental, off-by-default Claude Code feature in which Claude writes JavaScript that makes several tool calls in one step. It is meant for tasks that take many related tool calls:

* a change that repeats across many files, like the rename
* a search whose results need filtering before Claude reads them
* several independent commands that can run at the same time

Henrik starts `claude` with `CLAUDE_CODE_EXPERIMENTAL_CODE_MODE=1`, on v2.1.323 or later with a supported model such as Claude Opus 5.5, and describes the rename in a prompt.